Priyanka, a backend developer, asks Claude why her build fails. Claude asks which language version she uses. She answers, and then it needs to know her operating system, and then her framework. Four messages are gone before any fix appears, and the number of messages that she can send depends on her Claude plan.

For coding tasks in the Claude apps, the efficient approach is to describe the coding environment completely in the first message. That removes the clarifying rounds and makes better use of the plan's message allocation.

Her revised opening message might read: "I'm building a web service on Linux. Here are my language and framework versions, my dependency list and the command that I run. The build stops with the error below. What is causing it?" With the setup stated upfront, Claude has less reason to ask follow-up questions.